The `server_tool_use` block named `web_search` marks the start of a search in a streamed Claude Messages API response. A `content_block_start` event opens it, and `content_block_delta` events of type `input_json_delta` carry the query in `partial_json`:

```sse
event: content_block_start
data: {"type": "content_block_start", "index": 1, "content_block": {"type": "server_tool_use", "id": "srvtoolu_xyz789", "name": "web_search"}}

event: content_block_delta
data: {"type": "content_block_delta", "index": 1, "delta": {"type": "input_json_delta", "partial_json": "{\"query\":\"latest quantum computing breakthroughs 2025\"}"}}
```

The stream pauses while the search runs. Another `content_block_start` then delivers a `web_search_tool_result` block whose `tool_use_id` equals the earlier block's `id`, and Claude's answer with citations follows.